`-listen` is added to `cma-server-admin login` whenever the redirect URI registered for terminal login to a self-hosted Claude Managed Agents server is something other than `http://127.0.0.1/callback`. Its value depends on the registration in the identity provider:

* Microsoft Entra ID uses the URI `http://localhost/callback` and the flag `-listen localhost:0`.
* A provider that requires the port in the redirect URI uses a fixed-port URI such as `http://127.0.0.1:8123/callback`, which goes with `-listen 127.0.0.1:8123`.

The administrator registers the URI, and each developer supplies the flag.